At many nonprofits, the person who runs the programs also raises the money and writes every letter, proposal and report. Several of those jobs can be handed off for a first pass: locating funders who support the cause, seeing what their eligibility rules are, carrying numbers from earlier proposals into a fresh draft, picking the story for a year-end appeal, and measuring results and spending against an award letter. The tool for this is the Claude for Nonprofits plugin, a set of fundraising skills used in Claude Cowork. Its output is a starting point that needs human review.